**Q: How do I tell why a query ended? TypeScript Agent SDK. I can't distinguish a normal finish from running out of turns.**

Read `terminal_reason` on the result message. Version 0.2.91 of the Claude Agent SDK for TypeScript added this field to expose why the query loop terminated. Its values include `completed`, `aborted_tools`, `max_turns` and `blocking_limit`, so your two cases map to `completed` and `max_turns`. That list is not exhaustive, and the field is optional, so handle both unfamiliar values and an absent field.

Separately, the same version added `'auto'` to the public `PermissionMode` type, which made that permission mode a value you can reference in typed code.